Accounting and bookkeeping firms that maintain QuickBooks books for clients have a dedicated entry in the Claude marketplace. The listing describes its job as "Categorize, reconcile, close and report on QuickBooks client books, built for accounting and bookkeeping firms." A firm that wants Claude to handle those tasks across its clients' books adds the connector named Intuit Accountant Suite.